**Q: My colleague says summaries are so subjective that evaluating Claude's output is pointless. Is she right?**

She is right about the subjectivity and wrong about the conclusion. The Claude Cookbook guide "Summarization with Claude" (August 2024) calls summarization a very subjective topic: readers value different aspects of a summary, and the "best" one depends on the use case, the audience and the desired level of detail. Traditional automated metrics such as ROUGE scores also have limits in capturing coherence, factual accuracy and relevance. The guide still holds that there are feasible ways to evaluate summaries and feel comfortable with the results. Its own approach combines automated metrics, regular expressions and task-specific criteria, including custom checks run with the Promptfoo evaluation tool.